If a job involves only the words of an email, or existing text needs editorial polish, the Email Design & Copy - Automations.app plugin in the Claude marketplace has a dedicated option. Subject lines, preheaders, headlines, body copy and calls to action can be written fresh or rewritten in a supplied brand's language and tone using the skill named `write-email-copy`.